AI Fluency for Scientists (beta), a Claude Academy course, has learners build three things. The first is a workspace where Claude already knows their research, so they stop explaining it. The second is an agent that finds the new papers in their field and reports to them every week. The third is a five-task benchmark that shows whether a new model is better at their work.